An administrator who edits Claude Desktop on 3P configuration as JSON or a plist can define the remote Microsoft 365 connector by hand. The definition names the server `m365`, uses the `http` transport, and fills `oauth` with the registered desktop client app's Application (client) ID, the Directory (tenant) ID, and the scope:

```json
{
  "name": "m365",
  "url": "https://microsoft365.mcp.claude.com/mcp",
  "transport": "http",
  "oauth": {
    "clientId": "YOUR_APPLICATION_CLIENT_ID",
    "tenantId": "YOUR_DIRECTORY_TENANT_ID",
    "scope": "api://07c030f6-5743-41b7-ba00-0a6e85f37c17/access_as_user offline_access"
  }
}
```

FedRAMP and GovCloud deployments ask their Anthropic representative for a different URL and connector app ID. The finished object is added to `managedMcpServers`.